**Which settings give the host check something to look for**

Aisha configures Claude Desktop for a small web agency. She wants a warning when a client's staging server, reached over SSH, drops her limits, and she needs to know which settings count.

Claude Desktop 3.6556.1 or later runs a policy check in SSH remote sessions. It looks at whether Claude Code on the host lists the deny and ask rules sent with the policy as managed policy. Settings that produce such rules include:

- `builtinToolPolicy` entries other than `allow`
- scoped `disabledBuiltinTools` entries such as `Bash(curl *)`
- read-only folders
- a managed MCP server's `toolPolicy` entries set to `blocked` or `ask`

If Aisha's policy has no deny or ask rule, she gets no message or event unless Claude Code itself reports that it left the policy out. An entry like `Bash(curl *)` supplies a rule for the check.